Finding a customer's domain in Anthropic's file isn't sufficient if the legal name beside it belongs to a different company from the one you have an agreement with. In that case the customer isn't eligible for zero data retention (ZDR) by this route. Finding only the name requires you to verify it is the same company. Finding neither means no eligibility by this route, although criteria approved in writing by Anthropic remain available to apply. These are the three outcomes of matching against the eligibility list on Claude Platform.